Two kinds of edit turn copied policies into working IAM roles when you set up customer-owned storage on Amazon S3 by hand in the Enterprise Frontier Safeguards beta. Permissions need your own values in place of template references, your region and your KMS key's ARN among them. A trust policy is copied whole and gets one edit, the external ID that the Claude Console's **Your own tooling** option displays. Both come from the CloudFormation template, where the `transcripts` and `review` roles' permissions sit in `TranscriptsRolePolicy` and `ReviewRolePolicy`.